Four guardrails limit what Claude may do while maintaining an EU AI Act register of AI systems for a lawyer. Classification may not happen silently. The `[verify]` tags, which mark points to check against the current AI Act text, must stay in place. Substantial modification, meaning change beyond configuration, has to be flagged. Obligations may not be declared from a table. These rules are written into `/ai-inventory`, the per-system inventory skill of the ai-governance-legal plugin in Anthropic's claude-for-legal repository on GitHub.